Practice setting is one of the answers collected by the cold-start interview, the setup skill of the corporate-legal plugin in Anthropic's anthropics/claude-for-legal repository. It describes the kind of practice the user works in, and it feeds the escalation framing of every skill in the plugin. In-house users get "loop in GC" (general counsel), solo or small-firm users get "call outside counsel," and clinic users get "route to supervising attorney."